**Lookup order for `user_location` and `max_content_tokens`**

`user_location` localizes `web_search` results, and `max_content_tokens` caps the fetched page content that `web_fetch` includes in the context. In a multiagent session of Claude Managed Agents (beta), neither is combined across agents. A thread picks one value per setting, in this order:

1. Its own tool configuration, if the value is set there.
2. The agent that called it.
3. The current configuration of the session's agent.

Domain lists behave differently: all that apply to a thread are enforced together.